Claude Opus 5.5, Opus 5, Opus 4.8, Opus 4.7 and Opus 4.6 are older Claude models that keep a 1M-token context window and 128K max output. Per million tokens (MTok) of input and output, Opus 5.5 costs $4 and $20, and the other four cost $5 and $25. The same limits apply to Claude Fable 5.1 and Fable 5 ($10 and $50), Claude Sonnet 5.5 and Sonnet 5 ($2 and $10), and Claude Sonnet 4.6 ($3 and $15). Where possible, default to the latest models instead.